When the Python MCP (Model Context Protocol) tutorial client can't get its server going, the path is worth a look. Windows users need forward slashes, as in `C:/projects/weather`, or escaped backslashes, as in `C:\\projects\\weather`. Where a relative path such as `./weather` doesn't work, an absolute one such as `/Users/username/projects/weather` is the fix to try. Before either change, the first check is to take the client out of the picture and see whether the server starts by executing the server command directly.